A Claude Code `-p` run that reports a turn as `error_during_execution` may have hit a limit on repeated refusals. The matching message is "20 actions were refused and no work went ahead in between, so Claude stopped." It appears after 20 calls in a row were either blocked by auto mode's background classifier or refused by a safety check, and it marks the end of the turn. The limit applies in auto mode when `permissions.denyInsteadOfPrompting` is on, a setting that requires v2.1.319 or later.